**I figured I could save my page token on Friday and finish paging a local session transcript on Monday. The Claude Compliance API gave me a 400 instead. Why?**

The cursor was too old. When you start walking a transcript with `GET /v1/compliance/apps/sessions/local/{local_session_id}/messages`, the retention boundary (the point at or before which the child organization's turns are no longer returned) is pinned on the first page. That pinned boundary is honored for 24 hours. A cursor older than that is rejected with an explicit 400.

To recover, restart the walk: request the first page again without the `page` parameter, then follow `next_page` from there. The new walk reads under the current retention boundary.